The data handling terms for Claude Managed Agents (beta) name the endpoints they apply to. There are three:

- `/v1/agents`
- `/v1/sessions`
- `/v1/environments`

For these endpoints, the terms are no HIPAA eligibility and no eligibility for zero data retention (ZDR), with self-hosted Managed Agents under Legacy ZDR as the ZDR exception. Outcomes, the feature that has a session iterate toward a defined result, come under these terms. Polling `GET /v1/sessions/{session_id}` for an outcome's result is a call under `/v1/sessions`.